Find the Azure subscription that contains your Foundry resource, then confirm that Anthropic has enabled legacy zero data retention (Legacy ZDR) there. That check decides whether an agent server's model calls to Claude in Microsoft Foundry fall under Legacy ZDR. When it is enabled, those calls are treated the same as any other Foundry call, within the same eligible features and exclusions. This is how the arrangement applies to self-hosted Claude Managed Agents.